**Q: Our Windows machines run Git from a network share, and Claude Code in the desktop app stopped using Git Bash. Git is still on PATH, so why does it open PowerShell?**

Having Git on PATH is no longer enough if the entry points to the network. Claude Desktop v4.23118.1 (2026-11-09) changed how Claude Code on Windows finds the programs it starts itself, such as git. It stopped finding them through network (UNC) PATH entries, through relative PATH entries, or behind a link to a network share. Where Git can be found only in one of those ways, sessions use PowerShell instead of Git Bash. Check how your PATH reaches Git: a UNC entry, a relative entry or a link to the share would each explain the switch.